**The monitoring charts went flat**

Rosa, a site reliability engineer, sees that her collector stopped receiving data from Claude Platform over the weekend. The collector had an outage and is healthy again, but nothing arrives.

A telemetry destination is an endpoint registered for the organization to receive telemetry. Anthropic's Compliance API activity feed records `platform_telemetry_destination_auto_disabled` when a destination is disabled automatically after deliveries to it failed:

```
GET /v1/compliance/activities?activity_types[]=platform_telemetry_destination_auto_disabled
```

The field `telemetry_destination_id` identifies the destination with a tagged ID such as `"tdst_01HX..."`. If Rosa finds her destination's ID there, waiting will not help: no telemetry is sent to a destination disabled this way until an administrator enables it again. She reads the activity's `trigger` field for the reason, confirms that the cause is fixed, and asks an administrator to re-enable the destination.